**After signing in to the `ant` CLI under a new profile called `work`, I found two JSON files with the same name. Is one a leftover duplicate?**

No, both are expected. Anthropic's `ant` CLI stores each sign-in under a profile and names its files after that profile. Signing in writes the credentials to `credentials/<profile>.json`. The first sign-in for a profile also creates `configs/<profile>.json`.

So, for a profile that didn't exist before, this command:

```bash
ant auth login --profile work
```

produces `credentials/work.json` and `configs/work.json`. Later sign-ins under `work` write the credentials file again, while creating the file in `configs` belongs to the first sign-in. The credentials are stored under `$ANTHROPIC_CONFIG_DIR`, whose default depends on the operating system.